# Audit checklist: are Inference hooks file checks still working as configured?

Run through this list after file checks (beta) were paused, or after any plan change, in a Claude Enterprise organization. Inference hooks ask your AI security server for an allow or deny verdict, and file checks do so through a file frame, a request that describes the upload.

- [ ] **The file settings are visible.** They don't show on a HIPAA-ready Enterprise plan or for a few other organization types, where **Check prompts and tool calls** also can't be turned off. An organization that moved to that plan lost its file checks with no notice on the settings page.
- [ ] **Send file content matches your intent.** Any pause that turned **Check files** off turned this switch off too. Resuming **Check files** doesn't bring it back, so enable it again if your server needs file bytes.
- [ ] **Files over the limit holds the right choice.** **Block (default)** refuses a covered file above **Largest file size (MB)**, apart from shadow mode, files outside the rollout percentage, and cases a file check doesn't cover. **Allow with no check** passes it with no frame, so an oversized file escapes inspection.
- [ ] **A denied file is refused.** While enforcing, and about a minute after your last change, upload a file that your rules deny in a chat on claude.ai. Avoid plain text and code files, which might get no file check.
- [ ] **Your server recorded the deny** for that upload.

If the test file goes through, inspect **Recent errors**, your rules, **Enforce verdicts**, **Mode**, **Requests inspected (%)**, and **Who is inspected**.